Every Monday, Rafael briefs a trading desk on the days ahead, and he wants a written note that follows the same structure each time.

The catalyst-calendar skill in the equity-research plugin of Anthropic's anthropics/financial-services repository tells Claude to generate a forward-looking weekly preview in three parts. The first is this week's key events. An earnings entry follows this template:

```
1. [Day]: [Company] Q[X] earnings — consensus [$X EPS], our estimate [$X], key focus: [metric]
```

It sets the consensus EPS (earnings per share) beside the team's own estimate and names the metric to watch. Entries for other events explain why they matter for specific stocks, and entries for macro releases give expectations and positioning. The second part is an early heads-up on important events next week. The third part covers position implications.